A front-end developer, Sun-hee, shows users a preview whenever Claude opens a file. She picks the viewer by inspecting the content herself, and her line-range label breaks when the numbers are missing.

The Claude Messages API describes a viewed file with a `text_editor_code_execution_view_result` object, one form of the `content` of a `text_editor_code_execution_tool_result` block. It has a `content` string and a `file_type` whose value is `text`, `image` or `pdf`. Three numbers, `num_lines`, `start_line` and `total_lines`, are optional and can be null. Sun-hee can choose the viewer from `file_type` and draw the line-range label only when the numbers exist.

```json
{
  "type": "text_editor_code_execution_view_result",
  "content": "name,total\nNorth,120\n",
  "file_type": "text",
  "num_lines": 2,
  "start_line": 1,
  "total_lines": 40
}
```